**If a platform doesn't offer Claude's automatic prompt caching, I figure it just ignores the extra field, so I can send it everywhere. Safe?**

Not safe. A model or platform without automatic caching rejects the top-level `cache_control` field instead of ignoring it. Check availability for each model and platform you target, and leave the field out where it isn't supported.

On those targets, use explicit markers only, meaning `cache_control` attached to individual content blocks. For a large shared system prompt, mark the last system text block:

```json
"system": [
  {"type": "text", "text": "<large shared prompt>", "cache_control": {"type": "ephemeral"}}
]
```

For a multi-turn conversation, mark the last content block of the most recently appended turn on each request, which does by hand what automatic caching would otherwise handle.